**Q: In my agent loop on Claude Sonnet 5.6, I keep getting `thinking` blocks with nothing written in them. Can I strip those out before I send the tool result back? They look like clutter.**

Leave them in. In a tool-use loop on the Messages API, where your code runs the tool that the model asked for and then sends the conversation back, every `thinking` block from Claude Sonnet 5.6 should be returned unchanged. That rule includes the empty ones.

An empty block is normal. By default, a Claude Sonnet 5.6 `thinking` block carries a signature and no text. If your code filters the assistant's content when rebuilding `messages`, or tidies up blocks along the way, adjust it so each `thinking` block passes through exactly as you received it.